While fixing a permit-tracking app in a Code session in Claude Desktop, a developer noticed Claude opening an outdated copy of the project from another directory. His administrator, Joy, wants Claude's file reading kept to the folder being worked on. In Claude for Government, she can turn on **Block reads outside workspace folders** under **Sessions and access** on the **Config** page.

With it on, Claude's file tools in Code sessions in Claude Desktop cannot read files outside the session's project folder and any folders listed in **Allowed workspace folders**, the setting for which folders members can pick as project folders. It is off by default and needs Claude Desktop 1.46388.1 or later, since earlier versions ignore it. Joy should not assume shell commands are restricted the same way: the effect on shell commands Claude runs differs by operating system.